Anthropic's higher education page makes three statements about Claude and data. First, it says Claude meets the compliance requirements that higher education institutions have for student data. Second, it says Anthropic only uses data to train or improve its models when given permission. Third, it says Anthropic's security standards are designed to meet institutional compliance needs.